**Q: What happens in Claude for Manufacturing when a customer sends an updated version of a quote request we already logged?**

The plugin's customer-inquiry-intake skill tells Claude to detect that the new request for quotation (RFQ) is a revision of an earlier one and to link the two. Claude does this by setting the field `supersedes_rfq`, and it is told not to create a duplicate inquiry.

The skill explains the risk it is guarding against. When a revised RFQ quietly becomes a second inquiry, a plant can end up quoting the same job twice against different requirements, and then sending both quotes to the customer.